**Q: I'm new to the Common Room plugin for Claude. How does its compose-outreach skill know what my own company sells? Will it quiz me every time?**

A: It is set up to ask you at most once per session, and only as a last resort. The skill calls this information "company context": what your company sells and who it sells to (its ICP). Claude is told to load it only when a step uses fit, ICP or positioning, and not for plain lookups. The first place to look is `Me.company`, which gives the company's name, domains and a summary. If that is empty, Claude looks the company up as an Organization, then searches the web. Only when neither of those helps does the skill have Claude ask you.